**Will my Managed Agents MCP config work the same way on Amazon Bedrock?**

*We've been running an agent on the Claude API with MCP server URLs and plan to run it on Bedrock. I figure the setup carries over unchanged.*

Expect two differences. Claude Managed Agents is available in beta on Amazon Bedrock, but there AgentCore Gateways replace Model Context Protocol (MCP) server URLs, so the URL-based declaration you used on the Claude API is not how servers are identified.

The default permission policy also differs. On the other platforms, an `mcp_toolset` starts with `always_ask`, which needs user approval before each tool call; don't assume that default on Bedrock. Read Anthropic's guide "Claude Managed Agents for Amazon Bedrock" before configuring MCP there.